Three tools cover execution in the plugin that lets Claude manage sprites, the persistent Linux computers presented in the Claude marketplace as a place to run arbitrary code. One tool has the bare name `exec`, and the other two add a suffix to it: `exec_kill` and `exec_list`. The set is supplied by the Sprites MCP server.